**Ticket lookup, shell and screen control for a school IT desk**

A school district's IT agent has three jobs: read tickets from an in-house system, run shell commands, and click through settings screens. Its developer assumed all three would be declared with one template.

All of them go in the top-level `tools` parameter of a Claude API request, but client tools come in three entry styles:

- **User-defined tools.** The ticket lookup is the developer's own, so its entry has a `name`, a `description` and an `input_schema` (a JSON Schema of its parameters).
- **Anthropic-schema tools.** Bash and the text editor are declared by a date-versioned `type`. Each tool's own page lists the fields it accepts.
- **Client toolsets.** Computer use and browser use are each a single entry with no `name`, and that entry declares a fixed set of member tools.

The IT agent therefore sends one user-defined entry, one bash entry and one computer use toolset entry.